A systems administrator looks after a mixed fleet of Macs and Linux machines. Reading about the environment variables that can slip code into programs Claude Code launches, he wonders whether each one affects every process.

According to the README of sec-default, the Claude Code mod that refuses a person's plugin writes to ten such code-loading variables, each variable reaches some child processes and not all. `BASH_ENV` reaches a bash that is not interactive. `ENV` reaches an interactive shell in sh mode. `NODE_OPTIONS` reaches a Node child. On macOS, the system drops the `DYLD_` names (`DYLD_INSERT_LIBRARIES`, `DYLD_LIBRARY_PATH`, `DYLD_FRAMEWORK_PATH`) for protected binaries. So which of his hook commands a given variable could touch depends on what the command runs: a non-interactive bash script, a Node program or a protected macOS binary.